A score of 80% or higher is what a learner needs to pass the quiz at the end of AI Fluency for Builders, the Claude Academy course. A perfect result is not required. The 80% mark matters because the completion badge depends on it: the badge goes into the learner's account once this 8-question final quiz has been passed.